A mobile team lead, Tomás, wants a model to judge whether each pull request's description matches what the code does. He has been planning a script that gathers the title, commits and diff into one bundle for the model.

A custom classifier in Claude Approvals (public beta for Team and Enterprise organizations) already sees that material. A classifier answers a question about a change, and an approval rule can depend on the answer. A `repo/` classifier run can read the pull request's title, description, labels, author, commit messages, changed files, diff, approvals and required reviewers. It can also read the classifier's own earlier runs, the policy files, and the files under `.claude/classifiers/`.

Review threads need one more step. If Tomás lists `findings` under `tools` in the classifier's `def.yml`, the run reads parts of those threads too.